An editor names the eval cases for a Claude-powered headline writer things like `politics/budget vote`. This team's runner rewrites that to `politics_budget_vote` so it works in a file path. The developer, copying the list of studied and unread cases from the editor's sheet, has to decide which spelling to save.

In eval hill-climbing, the split's case IDs are recorded in `_state.json` exactly as they appear in the `prompt_id` field of `baseline/results.jsonl`, the results of the unmodified app's run. A runner that sanitizes ids for file paths keys its rows on the sanitized form, so the value to store here is `politics_budget_vote`, taken from the results file and not from the sheet.

The split, meaning which cases are read (train) and which stay unread (test), is fixed once and not changed in later rounds.